**A value carried from metadata into OAuth requests**

Authorization servers behind a remote MCP server should expect an additional parameter from the Claude Office add-ins on a third-party platform, and they must accept it. It appears whenever the add-in relies on the server's protected-resource metadata, the RFC 9728 document that names the authorization server. The add-in takes the `resource` value published there and includes it in its authorization request and its token requests. That parameter is also called `resource`, and it follows RFC 8707.